The Benevity integration in Claude, which gives Claude access to Benevity's database of verified nonprofit organizations, relies on Claude's ability to use remote connectors. That capability is what the integration is built on. The Benevity connector is found under Browse connectors in Claude's Connectors settings, and it is open to users on the Pro, Max, Ultra, Team, and Enterprise plans.